**Q: Do I need to pay or sign up for anything before Coinversa Pulse works in Claude?**

You need to sign up, but the required account costs nothing. Coinversa Pulse, the Claude marketplace plugin for live Hyperliquid trading data, requires a free Coinversa account, and you sign in to that account at the moment you connect the plugin. If your account is new, it comes with a 14-day Pro trial. So the sequence is to add the plugin to Claude, sign in with your Coinversa account during the connection step, and, as a new account holder, receive the Pro trial for those 14 days.